**Q: Since Anthropic made MCP, it only works with Claude, doesn't it?**

No, the Model Context Protocol (MCP) is not exclusive to Claude. It was created at Anthropic, but it is an open-source protocol that defines how LLMs communicate with external systems. According to Anthropic's October 31, 2025 article "What is Model Context Protocol?", Claude pioneered adoption of MCP, and other AI providers have since adopted the same protocol. The result, Anthropic says, is that anyone can connect to the same ecosystem of MCP servers, which are the components that applications such as Notion, Canva or Figma use to make their tools and data available to AI.